Internally, a coworking space calls its room lookup `rooms.find free slot`, and so far the developer has only explained it to Claude in a paragraph of the prompt.

The Claude Messages API takes such functions as client tools in the top-level `tools` parameter. A definition has three parts. `name` must match `^[a-zA-Z0-9_-]{1,128}$`: 1 to 128 letters, digits, underscores or hyphens. The dot and spaces in the internal name aren't allowed, so it needs renaming. `description` is plain text covering what the tool does, when to use it and how it behaves. `input_schema` is a JSON Schema object for the parameters.

```json
{
  "tools": [
    {
      "name": "find_free_room",
      "description": "Lists meeting rooms that are free on a date. Use it when a member wants to book. It does not reserve a room.",
      "input_schema": {
        "type": "object",
        "properties": {
          "date": { "type": "string", "description": "The day, e.g. 2030-04-12" }
        },
        "required": ["date"]
      }
    }
  ]
}
```